The launch checklist for a live sports-commentary feed has a line reading "capacity: same as today." The feed has run for two years on a first-party Claude API organization, and on Saturday its match-day traffic is due to move to Claude Platform on AWS, the Claude API platform billed through AWS Marketplace.

That line is an assumption the team should test. Signing up provisions a new Anthropic organization, independent of the old one, and new organizations are placed on the Start tier.

Before any production traffic shifts, the engineer should check the new organization's rate limits against match-day load. If they fall short, higher limits are requested in the Claude Console. The old and new organizations can serve traffic in parallel, so the feed can stay mostly on the first-party organization this Saturday and move over gradually.